An SDK for the Model Context Protocol (MCP) can hold the highest tier, Tier 1, without implementing experimental features or protocol extensions, because these are left out of the requirements of every MCP SDK tier. A tier rating therefore does not tell a developer whether such features are present in a given SDK. Two examples of what falls outside the tier requirements are Tasks and MCP Apps.